**Q: I'm drafting a protocol for a biologic with the clinical-trial-protocol skill. It'll look up the reference product in the Orange Book, won't it?**

Not for a biologic. According to Anthropic's clinical-trial-protocol skill (healthcare plugin, anthropics/healthcare repository), the reference for a BLA, the pathway it uses for biologics, is identified in the Purple Book. The Orange Book is where the reference drug is identified for an ANDA, the pathway for a generic of an approved drug, and for a 505(b)(2) application, the pathway for a modified approved product. The skill's notes for Claude describe both the Orange Book and the Purple Book as essential for drug and biologic research.